`kubectl apply` deployments of the Claude Enterprise MCP tunnel stack require the certificate option named "your own server certificate", and the same rule covers Kustomize. The option assigns the work this way:

- You create the certificate authority (CA).
- An Owner (Owner or Primary Owner role) adds that CA in claude.ai.
- The CA key stays in your own certificate system.
- You issue and renew the server certificate for the stack's proxy.